**How to start and monitor a Claude finetuning job on Amazon Bedrock (Python, `boto3`)**

These steps follow the August 2024 Claude Cookbook tutorial for Claude 3 Haiku. They assume that you have a JSONL training file at `dataset_path`, an S3 bucket you control, an AWS service role ARN, and the foundation-model ARN of the base model in `base_model_id`.

**1. Upload the training file.** The dataset should be available on Amazon S3 before the job starts.

```python
import boto3

bucket_name = "YOUR_BUCKET_NAME"
s3_path = "json_mode_dataset.jsonl"
s3 = boto3.client("s3")
s3.upload_file(dataset_path, bucket_name, s3_path)
```

**2. Configure the job.** Hyperparameters are the settings that control training. The tutorial sets three of them, with example values of 5, 4 and 1.0.

```python
job_name = "anthropic-finetuning-cookbook-training"
custom_model_name = "anthropic_finetuning_cookbook"
role = "YOUR_AWS_SERVICE_ROLE_ARN"
output_path = f"s3://{bucket_name}/finetuning_example_results/"

epoch_count = 5
batch_size = 4
learning_rate_multiplier = 1.0
```

**3. Launch it** with the `bedrock` client. The f-strings turn each number into a string inside `hyperParameters`.

```python
bedrock = boto3.client(service_name="bedrock")
bedrock.create_model_customization_job(
    customizationType="FINE_TUNING",
    jobName=job_name,
    customModelName=custom_model_name,
    roleArn=role,
    baseModelIdentifier=base_model_id,
    hyperParameters={
        "epochCount": f"{epoch_count}",
        "batchSize": f"{batch_size}",
        "learningRateMultiplier": f"{learning_rate_multiplier}",
    },
    trainingDataConfig={"s3Uri": f"s3://{bucket_name}/{s3_path}"},
    outputDataConfig={"s3Uri": output_path},
)
```

Two S3 locations appear in this call. `trainingDataConfig` names the file uploaded in step 1, and `outputDataConfig` names the S3 output path for the job.

**4. Check progress.** While training runs, ask the same client for the job's status, passing the job name as `jobIdentifier`:

```python
status = bedrock.get_model_customization_job(jobIdentifier=job_name)["status"]
```